The absence of both the "MDM only" label and the "Admin Console only" label on a configuration key for Claude Desktop on third-party (3P) deployments marks the ordinary case. Such a key can be set in an MDM (device management) profile, set in the local configuration file, or returned from a bootstrap server, the HTTPS endpoint in `bootstrapUrl` that supplies a per-user JSON config overlay. Labels of this kind appear only where a key differs from most keys.